A nightly cleanup script for an e-commerce catalog enricher removes old sessions. Some requests fail with a 400, and once a half-finished product batch was cut short.

Both outcomes come from open workflow runs, the multi-thread jobs that an agent starts under dynamic workflows in Claude Managed Agents (beta). While a run is open, the server might reject an archive or delete with a 400, where `error.details.error_code` can be `"workflow_run_open"`, regardless of the status the session shows. It might instead accept the request and end the run. Neither request is safe while you still want the work.

The script should follow this order:

1. Send a `user.message` asking the agent to stop its runs, or wait for `workflow_run.status_ended` from each run. A paused run might never end unaided.
2. Once the session is `idle`, send the archive or delete.